Tool calls in a Claude API request can be optional, required, pinned to one tool, or forbidden, and `tool_choice` selects among these. Optional is the default, written `{"type": "auto"}`. Requiring one or more tools is `{"type": "any"}`. Pinning the call uses `{"type": "tool", "name": "..."}` with the tool's name filled in. Forbidding tools is `{"type": "none"}`. The required and pinned forms depend on the model: Claude Opus 5.6, Claude Opus 5.5, Claude Sonnet 5.6, Claude Sonnet 5.5, Claude Fable 5.2, Claude Fable 5.1, Claude Mythos 5.2 and Claude Mythos 5.1 answer them with a 400.